**`PostToolBatch` compared with `PostToolUse`**

`PostToolBatch` and `PostToolUse` are both Claude Code hook events that follow tool execution, but they fire at different rates. `PostToolUse` fires once per tool, so it fires concurrently when Claude makes parallel tool calls. `PostToolBatch` fires exactly once and receives the full batch. That makes it the right place to inject context that depends on the set of tools that ran and not on any single tool.